Two preparations come before any tracked change is scripted in a Word document: learning the editing patterns and extracting the file's XML. Extraction uses the unpack script, which also proposes the RSID (an identifier of the sort found in `w:rsidR` attributes) to use for the new changes:

```bash
python ooxml/scripts/unpack.py <file.docx> <dir>
```

The reading comes first and is mandatory: all ~600 lines of `ooxml.md`, never with range limits, focusing on "Document Library" and "Tracked Change Patterns". Both requirements belong to the docx skill of the resume-generator demo in anthropics/claude-agent-sdk-demos.